**Q: I figured the Zoom Video SDK for Web has a separate audio client, the way it has one for chat. Where do I get it?**

The hierarchy in the Zoom plugin's navigation guide has no separate audio client. Audio functions are on the media `Stream` from `client.getMediaStream()`. To connect and disconnect audio, use `startAudio(options?)` and `stopAudio()`. For muting there are `muteAudio(userId?)`, `unmuteAudio(userId?)`, `muteAllAudio()` and `unmuteAllAudio()`, and `isAudioMuted(userId?)` returns a boolean. Device handling covers `switchMicrophone(micId)`, `switchSpeaker(speakerId)`, `getMicList()`, `getSpeakerList()`, `getActiveMicrophone()` and `getActiveSpeaker()`. The last audio function is `enableBackgroundNoiseSuppression(enable)`.

```js
client.getMediaStream().startAudio();
client.getMediaStream().muteAudio();
```